`taskBudget` is an alpha option in the TypeScript Agent SDK with the shape `{ total: number }`. It sets an API-side task budget, and the number is measured in tokens. When the option is set, the model is told how much of its token budget remains, so that it can pace its tool use and wrap up before reaching the limit. The default is `undefined`.

```typescript
import { query } from "@anthropic-ai/claude-agent-sdk";

const result = query({
  prompt: "Audit the dependencies",
  options: { taskBudget: { total: 100000 } },
});
```